The person who handles IT for a small architecture office is wary of integrations that lock the firm to a single vendor. Looking at the Fastmail listing in the Claude marketplace, he asks whether the connection method belongs to one AI company. Fastmail's listing addresses the point directly: "MCP is an open standard, not tied to any one AI provider, for how AI clients talk to external data and tools." In this arrangement Claude is the AI client, and the Fastmail account supplies the external data and tools through Fastmail's MCP server. By Fastmail's description, then, the server he would add to Claude speaks a standard that is open and independent of any particular AI provider.